**Q: How do I subscribe to Zoom events for just one meeting, say 123456789? I can't work out where that option would be.**

For most Zoom event systems, that option does not exist. The partner-built Zoom plugin for Claude treats "subscribe to events for a specific meeting" as a misconception in its guide "Retrieve Meeting Details and Subscribe to Events". Most Zoom event systems are account-level, which means one subscription receives events for all meetings in the account, not only meeting 123456789. Webhooks and WebSockets both work this way.

The guide's solution is to filter events by meeting ID in your handler code, the code that receives each event. The Meeting SDK and RTMS (real-time media for bots) are the patterns it lists as meeting-specific.